**Can I watch a Managed Agents run in progress, or only see the result at the end?**

You can follow it live. Claude Managed Agents (beta) streams events, the messages exchanged between your application and the agent, so you get real-time updates while the agent works. Open the stream first, then send the user message. In the Python SDK, with an `Anthropic` client and an existing session:

```python
with client.beta.sessions.events.stream(session.id) as stream:
    client.beta.sessions.events.send(
        session.id,
        events=[
            {
                "type": "user.message",
                "content": [{"type": "text", "text": "Write and run a hello world script"}],
            },
        ],
    )

    for event in stream:
        match event.type:
            case "agent.tool_use":
                print(f"[Using tool: {event.name}]")
            case "session.status_idle":
                break
```

Here each `agent.tool_use` event names a tool as the agent uses it. The agent's text arrives in `agent.message` events.